A startup founder who handles her own sales has a first meeting booked with a company she barely knows. She is tempted to open with a pitch but suspects she should learn something first.

For this kind of meeting, the call-types guide in the Common Room plugin's call-prep skill describes a Discovery call, whose goal is to understand the prospect's pain, context and fit. The plugin, from Anthropic's knowledge-work-plugins repository, connects Claude to Common Room's signal data.

The guide's Discovery prep begins with identifying which signals triggered the meeting. Next come open-ended questions tied to those signals, so that what she asks relates to why the meeting is happening. The prep also includes forming a hypothesis about the prospect's primary use case, drawn from Spark persona and activity data. Spark is one of the research sources behind the plugin's outputs, along with RoomieAI.